**`exportName` uniqueness in tres-report-create**

`exportName` is the name given to a TRES Finance report when its export is triggered, and the `tres-report-create` skill later uses it to look the report up. The skill, shipped in the TRES Finance plugin for Claude Code, advises making the value unique for each run, for instance by appending the date or a timestamp. That way the lookup by name lands on the newly created row and not on an older report that happens to share the name.